Hannah's support agent needs two additions: a way to look up a customer's order, and a record of each action that it takes. She plans to give the model one function for each and ask it nicely to call the logging one every time.

Anthropic's Agent SDK for Python has a separate mechanism for each job. The order lookup should be a tool. A tool appears in the model's tool list, the model chooses to call it mid-turn, and it suits capabilities that the agent needs. The record should be a hook. A hook is a callback that the SDK fires automatically on lifecycle events, such as a user submitting a prompt or a tool being about to run. The model isn't aware of it, so the logging doesn't depend on the model's choice. Hooks suit guardrails, context injection, logging and blocking.